**Before and after: editing a round's chat update**

In the `/claude-api hillclimb` loop, a Claude-powered app is changed and re-scored on a fixed eval each round, and the user receives a short chat update afterward. Consider this draft:

> Most cases are done and v3 seems better. Details are in the report.

It has two faults. It passes judgment before all cases have landed, although an unfinished batch can point one way and finish the other. A mid-run figure that cannot be avoided needs an `N/total` label. The draft also omits the variant's test movement and the change that caused it.

The corrected update is sent after the last case and opens with a one-line headline in the form "v3 test 0.71 -> 0.74, change: <one line>". What comes next depends on the report in use.

**With the full viewer**, a pointer takes the place of the table:

```
v3 test 0.71 -> 0.74, change: <one line>
report.html#tab=summary
```

The Summary tab at that address holds the same rows as the markdown status table. It can be sorted, and the diff drawer for a variant is one click away.

**With the lite report**, a link is not a substitute, because that report displays the primary metric only. The markdown table is pasted under the headline, since it is what carries the guardrail, perf, `$/run` and `spend` columns. The table is followed by a line naming the best round so far and the next experiment, for example:

> Best so far: round 1 (test 0.70). Next: combine round-1 rule with `effort=medium` and re-check latency.